### Declared context-usage fields that never arrive

Three optional arrays in the TypeScript Agent SDK's `SDKControlGetContextUsageResponse` type don't show up when an application calls `getContextUsage()`. Code can reference them because the type declares them, but the response leaves them out, so an application shouldn't depend on them for data. The missing fields are `systemPromptSections`, `systemTools` and `deferredBuiltinTools`.

```typescript
// q is the Query object that query() returned
const usage = await q.getContextUsage();
console.log(usage.systemTools); // undefined: absent from the response
```